**`pending` versus `running` on a Claude Managed Agents dream: what's the actual difference? My token counts are sitting at zero.**

The two values separate waiting from working. Dreams, a research preview feature that reorganizes a memory store using past session transcripts, run asynchronously. A `status` of `pending` means the dream was created successfully and is queued. The create response comes back in this state, with every `usage` counter at 0.

A `status` of `running` means the pipeline is processing. The dream's `usage` updates as that work progresses, so the token numbers move during this phase. In Python you can see both fields by fetching the dream again:

```python
dream = client.beta.dreams.retrieve(dream.id)
print(f"status={dream.status} input_tokens={dream.usage.input_tokens}")
```

The C# and Go SDKs spell these fields `Status` and `Usage`.